# Where async tools can be refused in Claude Managed Agents

A developer who uses async tools in Claude Managed Agents (beta, header `managed-agents-2026-04-01`) can meet a refusal at two moments, and each is reported through a different channel.

The first moment is session creation, where the refusal is an HTTP response. Its status is 400 and its error code is `async_tools_unsupported`. The message contains one of two phrases. With `does not support async tools`, a named model is at fault, and the developer picks a supported model or leaves out `async_tools`. With `is not available for this session`, Anthropic isn't offering the feature to the caller or for that configuration, or has ceased to offer it. The developer then leaves out `async_tools` or contacts support. Should Anthropic end the offer for new sessions, the sessions created earlier retain their async tools.

The second moment comes while a session runs, and the refusal arrives as an event on the session's stream. If the Messages API declines async tools for the thread's model or for the organization, the stream shows `model_request_failed_error`. That type isn't specific to async tools, since other failed model requests carry it as well.

Recovery takes more work at this second moment because a session already exists and may have open scripts. The developer interrupts the agent to end them, then creates a fresh session. That session omits async tools, unless the model was the cause and a supported model can take its place.